# Decision guide: which stream type does a Rust call return?

The Anthropic Rust SDK (`anthropic-sdk-rust`) has methods that return a stream and neighbouring methods that return a single struct. Three stream types appear on the message, batch and file accessors, and each answers a different need.

**A reply should arrive as streamed events.** Choose `client.messages().create_stream(MessageCreateParams)`. Awaiting it gives an `EventStream<MessageStreamEvent>`. If the finished reply in one piece is enough, choose `client.messages().create(MessageCreateParams)`, which gives a `Message`. Both methods call `POST /v1/messages` and take the same params type, so streaming is selected by the method name.

**The outcome of a message batch is wanted.** Choose `client.messages().batches().results(BatchResultsParams)`. It calls `GET /v1/messages/batches/{message_batch_id}/results`, and the awaited value is a `JsonlStream` whose item type is `MessageBatchIndividualResponse`.

**The contents of a file are wanted.** Choose `client.files().download(FileDownloadParams)`, which calls `GET /v1/files/{file_id}/content` and returns a `ByteStream`. When only information about the file matters, `client.files().retrieve_metadata(FileRetrieveMetadataParams)` is the right method. It calls `GET /v1/files/{file_id}`, without the `/content` suffix, and returns `FileMetadata`.

| Need | Method | Awaited type |
| --- | --- | --- |
| Streamed reply | `messages().create_stream` | `EventStream<MessageStreamEvent>` |
| Whole reply | `messages().create` | `Message` |
| Batch output | `messages().batches().results` | `JsonlStream<MessageBatchIndividualResponse>` |
| File contents | `files().download` | `ByteStream` |
| File details | `files().retrieve_metadata` | `FileMetadata` |